Family-history narratives were the selling point of a genealogy service, and in mid-July 2024 its developer was still producing each one in pieces. Claude Sonnet 3.5 wrote a few generations per request, and a script glued the parts together, leaving visible seams where the tone shifted.

A beta option released on July 15, 2024 fit the need for one long, continuous response. It allowed Claude Sonnet 3.5 to generate outputs up to 8,192 tokens in length. The developer turned it on by sending this header with the request:

```
anthropic-beta: max-tokens-3-5-sonnet-2024-07-15
```

The header applied to Claude Sonnet 3.5 and marked a beta feature. It stayed necessary until August 19, 2024, when 8,192-token outputs on Claude Sonnet 3.5 left beta and the header was no longer required.